**Why does my Foundry URL end in `/anthropic`?**

*I swapped `getBaseUrl()` for `baseUrl()` on `FoundryBackend` to get things compiling, and the string has `/anthropic` at the end. Did I pick the wrong method?*

You picked the right one. In the Claude API Java SDK release for API version `2026-10-21`, `FoundryBackend.getBaseUrl()` is removed and `baseUrl()` is the method to call. It returns the URL that requests go to, and that URL ends in `/anthropic`, so the suffix is expected.

The value comes from one of two places: the base URL that you set, or the URL built from the Foundry resource. To read the resource itself, call `resource()`, which replaced `getResource()` and returns an `Optional<String>`.